Where do the operations run when an MCP server reads, edits or searches notes in the NotePlan app on macOS? For the plugin called Noteplan in the Claude marketplace, the answer given by its listing is the user's own device: every operation is said to run locally there. The claim belongs to the listing and concerns the operations of the Noteplan server.